System reminders, the context messages Claude Code adds to the conversation in a Claude Agent SDK session, include these kinds:

- Project instructions: the CLAUDE.md files loaded by the `settingSources` option.
- Output style instructions: those of the active output style, in the main conversation.
- Attribution: the `Co-Authored-By` trailer and pull request footer from the `attribution` setting.
- Hook output: text your hooks return as `additionalContext`.
- Available skills: names and descriptions of the skills Claude can call.
- Available subagents: names and descriptions of the subagents Claude can start.